**Q: I ran `/doctor` in Claude Code and it listed some problems, but I'm a beginner and don't know how to resolve them. Do I have to work them out myself?**

You can hand them to Claude. Claude Code 2.1.105, released April 13, 2026, improved `/doctor` so that pressing `f` had Claude fix the issues it reported. Run `/doctor`, read through what it found, and press `f`.

That release also improved the layout of `/doctor` with status icons. If your `/doctor` has neither the icons nor the `f` shortcut, run `claude --version` to see whether your installation predates 2.1.105.